**Cache hit price on Claude Opus 5? And does the ratio carry over to other models?**

A prompt caching read, where input comes from the cache, costs $0.50 per million tokens (MTok) on Claude Opus 5. That is 10% of its $5 / MTok base input price. The ratio does not carry over, because the cache read price differs by model:

| Share of base input price | Models |
| :---- | :---- |
| 10% | Claude Opus 5 |
| 5% | Claude Opus 5.6, Opus 5.5, Sonnet 5.6, Sonnet 5.5 |
| 2.5% | Claude Fable 5.2, Mythos 5.2, Fable 5.1, Mythos 5.1 |

Apply each percentage to that model's own base input price. For Claude Opus 5.6, 5% of $4 gives $0.20 / MTok.